A support engineer is reproducing a customer's bug across several open MCP servers. She has lost track of which ones speak the older protocol generation, and the bug report needs the exact version that was agreed with one of them.

Two commands in the experimental `mcpdo` client, from the `@modelcontextprotocol/inspector` package, answer this. `connections/list` shows what is open and tags each connection with its protocol era, either `[legacy]` or `[modern]`. `connections/show <name>` goes into detail for one connection: the negotiated version, server info and capabilities. It also gives the supported-versions list when the server was probed.

```bash
mcpdo connections/list
mcpdo connections/show my-server
```

If a connection landed on the wrong era for her test, she can connect with `--era legacy`, `--era auto` or `--era modern`.